`quickdesign image generate` and `quickdesign video generate` are the generation commands of the QuickDesign CLI (@quickdesign/cli). An image is created and saved with `quickdesign image generate --prompt "..." --model nano-banana-2 --wait -o <file>`. A Seedance 2.0 reference-to-video clip uses `--provider seedance` and repeats `--reference-image`, and its prompt refers to those images as `@Image1` and `@Image2`:

```bash
quickdesign video generate --provider seedance \
  --reference-image https://cdn.example.com/bracelet.jpg \
  --reference-image https://cdn.example.com/model.jpg \
  --prompt "@Image2 wearing @Image1, slow catwalk" \
  --aspect-ratio 9:16 --duration 5 --wait -o ./catwalk.mp4
```